**If starting a message thread fails for any reason, should I quietly resend without the thread so users never see an error?**

Only for one reason. When you manage Claude Messages API message threads by hand (beta `message-threads-2026-08-12`), a create request, whether it's the first turn or a replay of the full conversation into a new thread, has a single error worth absorbing: `thread_unsupported_request`. On that code, mark the conversation as unthreaded and resend the same turn without `thread`. Re-raise every other `anthropic.APIStatusError`. In this Python handler, `error_code(e)` returns `error.details.error_code` from `e.body`, and `threaded` records whether the conversation may use a thread:

```python
except anthropic.APIStatusError as e:
    if error_code(e) != "thread_unsupported_request":
        raise
    threaded = False  # resend this turn without thread
```